**Worked example: one question for an issue tracker MCP server**

The evaluation guide in the mcp-builder skill of the anthropics/skills repository has authors test an MCP server with hard questions that an LLM must answer through the server's tools. The output is an XML file: an `<evaluation>` root element holds `<qa_pair>` elements, each with one `<question>` and one `<answer>`. Below is the guide's Issue Tracker MCP sample placed in that structure.

```xml
<evaluation>
   <qa_pair>
      <question>Among all bugs reported in January 2024 that were marked as critical priority, which assignee resolved the highest percentage of their assigned bugs within 48 hours? Provide the assignee's username.</question>
      <answer>alex_eng</answer>
   </qa_pair>
</evaluation>
```

**Why it is hard.** The LLM has to filter bugs by date, priority and status, group them by assignee, calculate resolution rates and interpret timestamps to find the 48-hour windows. Because there may be many bugs, the question also tests pagination. Other samples in the guide add difficulty by describing a project by its purpose instead of its name, or by requiring several searches and a comparison before the final lookup.

**Why the answer holds still.** "January 2024" is a fixed time window over historical data. The guide requires stable answers drawn from old content and "closed" concepts, such as ended conversations, launched projects and answered questions. The same concern applies when asking for a paper's name: the wording must be specific enough to avoid confusion with later papers.

**Why it asks for one username.** Lists, complex objects and natural language text are ruled out as answers unless direct string comparison can straightforwardly verify them, they can be realistically reproduced, and an LLM is unlikely to return them in another order or format.